**Do Claude Code's proxy and certificate variables have to live in my shell profile? I'd much rather keep them in a config file.**

A shell profile is not required. The enterprise network variables that Claude Code uses, meaning those for a proxy server, a custom Certificate Authority (CA), and a client certificate for mutual TLS, can go in Claude Code's `settings.json` instead of being exported in the shell. One caveat applies: configuring them through `settings.json` has limits in cloud sessions and in Claude Desktop sessions, so check those limits before relying on the file in either place. If you stay with shell exports, set them before you launch Claude Code, since exported values are read once at startup.